**Question from a data engineer: overnight batches of support tickets**

*We classify tickets overnight with batch processing on the Claude API, and a few come back refused. Can I add `fallbacks="default"` to those batch requests the way I did for our live endpoint?*

No. Server-side fallback, the Messages API beta that reruns a refused request on another model inside the same call, conflicts with batch processing, so a batch request can't carry the `fallbacks` field. Two other features are off limits in the same way: a fallback credit token and the SDK's client-side fallback middleware. Any one of these three rules out `fallbacks` on that request. Your live endpoint can keep using it with the `server-side-fallback-2026-07-01` beta, provided those requests don't include a fallback credit token and don't run through the client-side middleware.